**Cited answers from Claude on Microsoft Foundry**

*We access Claude through Microsoft Foundry. I've been prompting it to quote its sources by hand because I figured the built-in option wasn't offered there. Was I wrong?*

You were. Microsoft Foundry supports Claude's citations feature through the Messages API, with all models, and its status there is stable. Citations replace your prompt workaround: enable them on a `document` content block, and the response returns the passages that support each claim. A plain text document block looks like this in JSON:

```json
{
  "type": "document",
  "source": {
    "type": "text",
    "media_type": "text/plain",
    "data": "The warranty lasts two years."
  },
  "citations": {"enabled": true}
}
```

You might also see cost savings compared with prompting for direct quotes, because the `cited_text` field does not count toward output tokens.